A procurement analyst at a logistics firm works in a desktop AI app that her company runs through its Google Cloud account. She can hand it long jobs and the developers use it for coding, but she has had no tab for a quick question.

That changed on June 22, 2026, when Anthropic announced that organizations using Claude Desktop through AWS, Google Cloud, and Microsoft Foundry now get the full Desktop experience. Chat, Claude Cowork, and Claude Code all come in one app. Before that date, these customers only had access to Claude Cowork and Claude Code, which explains the missing tab.

Whether she sees chat depends on her IT team. Each of the three surfaces has its own policy key, so the organization decides who gets which one, and when.